An MCP Task can stay open for up to 24 hours in a Claude Managed Agents session with async tools (beta), but on Claude Platform on AWS its result is lost if 6 hours pass with no user event while it is unfinished. Two practices protect the result: place the long task on the primary thread, and send a `user.message` within that window. A subagent's thread gains nothing from the message. The 6-hour boundary is the reauthentication requirement on that platform.